**Briefing for administrators: Claude Code 2.1.271**

Four items in the 2.1.271 release of Claude Code, Anthropic's agentic coding tool, concern people who manage it for an organization.

**1. Fast mode reaches remote sessions.** Claude Code Remote sessions, which run in the cloud or on self-hosted runners, gained fast mode in this release. It can come from the host's fast-mode setting or from `/fast` typed in the session. Either route applies only where the organization allows it.

**2. Chargeback rates can be marked up.** The release added support for a `multiplier` above 1, with 10 as the ceiling. It is accepted in two places: the `modelPricing` managed setting and the `pricing` block of the Claude apps gateway. The purpose is marked-up internal chargeback rates.

**3. Runners can label a host drain.** The self-hosted runner received a new flag:

```bash
claude self-hosted-runner --drain-marker-file <path>
```

If the file at that path exists at a SIGTERM drain, the runner tells the server that its exit was a host drain. The report is telemetry only.

**4. Claude Code on the web changed two screens.** In admin settings, the Cloud environments editor gained a Custom network access option. It offers the same allowed-domains list as the environment dialog on claude.ai/code. Separately, the Routines page on claude.ai/code moved to a new layout with Yours and Templates tabs, and its calendar view was removed, so anyone who relied on that view will no longer find it there.